**I'm new on a research team and a client has asked for a write-up of a whole industry. Which part of the Market Researcher plugin fits, and what would the report cover?**

Look at sector-overview, one of the components of the Market Researcher plugin in the Claude marketplace. It creates comprehensive industry and sector landscape reports, and those reports cover four areas: market dynamics, competitive positioning, key players and thematic trends. Client requests like yours appear among the uses that the listing names for sector-overview. Sector initiations are another, a term for the report that begins research coverage of a sector.